**Effort level from a Remote Control device**

The effort level of a Claude Code session can be set from a device connected through Remote Control, either with `/effort` or with the device's effort control. Claude Code applies the level to the session running on your machine. The exception is a level pinned with `CLAUDE_CODE_EFFORT_LEVEL`: the session keeps the pinned level. Picking a level from the effort control requires Claude Code v2.1.234 or later on your machine.